The Compliance API error format is the standard Claude API error format. A failed request comes back with a non-2xx HTTP status code, a `request-id` response header, and a JSON body whose `error` object holds `type` and `message`:

```json
{
  "error": {
    "type": "permission_error",
    "message": "Missing required scopes. Got: ['read:compliance_activities'] Needed one of: ['read:compliance_user_data', 'read:org_audit']"
  }
}
```

When you escalate a failure to support, include the value of the `request-id` header.